**A `beta:` prefix for terminal model queries**

Adding a beta header to a model listing from the terminal requires a prefixed command once the `ant` CLI runs on Claude API version `2026-10-21`. The subcommand and flag keep their form, but `ant models list --beta "$BETA"` is no longer valid, since none of the `ant models` commands accept `--beta`. The working command uses `ant beta:models`:

```bash
ant beta:models list --beta "$BETA"
```